When a join fails in a Zoom Meeting SDK Web Client View app, an error dialog appears by default; that behavior belongs to `isShowJoiningErrorDialog`, the one advanced boolean on `ZoomMtg.init()` that starts as `true`. Debug logging, automatic media fixes, disabling web isolation and automatic cleanup on page close are off until requested. The Zoom plugin's Client View skill maps them, respectively, to `debug`, `patchJsMedia`, `disableCORP` and `leaveOnPageUnload`, each `false` by default.

```javascript
ZoomMtg.init({
  leaveUrl: '/meeting-ended',
  debug: true,
  leaveOnPageUnload: true,
  isShowJoiningErrorDialog: false
});
```